An alert-explaining chatbot at a verified organization puts the same 60,000-token rule catalog in front of every question, about 1,000 times a day. At Claude Mythos 5.1's base input price of $10 per million tokens (MTok), those 60 million tokens cost $600.

Prompt caching fits this repetition. Tokens served from the cache are billed as cache reads, at $0.25 / MTok on Claude Mythos 5.1, so 60 million of them cost $15. Cache writes are priced separately.

That read price is 2.5% of base input, but the percentage varies by model:

- 2.5%: Claude Mythos 5.1, Claude Mythos 5.2, Claude Fable 5.1 and Claude Fable 5.2
- 5%: Claude Opus 5.6, Claude Opus 5.5, Claude Sonnet 5.6 and Claude Sonnet 5.5
- 10%: other models

Only organizations verified through Anthropic's verification programs can use Claude Mythos 5.1.